**Four safeguards in the Claude Security continue-scan recipe, compared**

The Claude Security plugin for Claude Code resumes a stopped scan through its `continue-scan.md` recipe, which repeats the scan's `Workflow` call. Four of its rules concern which folder, configuration or script takes effect. In them, `scanRoot` means the scan's root folder.

Two are flat prohibitions. Claude never adds a git `safe.directory` entry, not even for a single call, because that makes git apply the directory owner's `.git/config`, and such a file can run commands. The option may be mentioned to the user only together with the words "if you trust that owner". Claude likewise never passes `scriptPath` on the resumed call, although a notice may offer it, because the session's copy of the script would then run instead of the plugin's own.

The other two depend on the working folder. When the call's `mode` is not `scan` and `pwd` does not print `scanRoot`, Claude passes `gitFromCwd: false`, since the agents' plain git would otherwise read a different folder. When the original scan had run a `cd` into `scanRoot` and the working folder has since ended up above that root, Claude repeats the `cd` in its own Bash call before checking the repository's commit with git, and it runs the `cd` back before any stop that follows.

That last rule has a condition that halts the job. Claude does not repeat the `cd` if any of these now stands in the root or in a folder between it and the working folder:

- a `.claude/workflows` entry,
- a `.claude/output-styles` entry,
- a `.claude` that is a link.

In that case Claude names what it found, says the command can go on there only after it is gone, and stops.